Once a language migration's translation queue is empty, the next job in Anthropic's Claude Code Migration Kit is a build over everything to collect compiler errors. That job may start only when `queue_runner.mjs status` reports zero items left in the Step 3 queue. It should not run at all when, per the kit's README, Step 4 dissolved into Step 3, since the cheap referee has then already done its checking inside the loop. The file that sets these conditions for Step 4 is `prompts/05-survey-build.md` in the repository anthropics/code-migration-kit-with-claude-code.